**Q: We got a `workspace_member_spend_limit_created` activity from the Compliance API with `account_id: null`. Is that bad data? A member limit should have a member.**

The data is fine. In the feed at `GET /v1/compliance/activities`, `workspace_member_spend_limit_created` covers two cases: the creation of a Claude Code spend limit for one member, and the creation of a workspace-default Claude Code spend limit.

The `account_id` field separates them. For a per-member limit it holds the user's tagged ID, and for a workspace-wide default it is null. So your activity fits someone creating a default limit for the whole workspace, and the optional `workspace_id` gives that workspace's tagged ID. Since `account_id` is both optional and nullable, don't make it a required string in your schema.